**Architecture note: where each limit lives in a Claude agent harness**

A harness is the application code that runs a loop of Claude API calls and tool results. This note assigns each limit to the component responsible for it.

**The Claude API** enforces one limit, `max_tokens`. Its reach ends with the single response it was set on.

**The harness** enforces the other two hard limits. It counts calls and ends the task at a cap on calls per task, and it watches the clock and ends the task at a timeout.

These three are *stops*: enforced from outside and hidden from the model. Each has a counterpart that **the model** can see, called a *signal*. For tokens it is a task budget covering the loop, for calls a last-call message, and for seconds the elapsed time. The model may pace itself to a signal, but no component enforces one.

**Why the harness implements both.** Consider a call that stalls. A clock, a budget or a last-call message does not hold in that situation, and only a stop ends the wait. Now consider a task that reaches a stop without any warning: it ends with no answer. Pairing the two kinds covers both weaknesses.

**A placement hazard.** In an agent loop, signal text can land near tool output. Some Claude models interpret harness text inside a tool result, or immediately following one, as a possible prompt injection. The behavior is model-specific, so read the migration guidance for the target model before adding a last-call message, a clock or any other signal.